A logistics company's agent has to reach three outside systems. The dispatch tool is an MCP (Model Context Protocol) server with an OAuth sign-in, the warehouse tool is an MCP server that takes a fixed key, and the weather service is a plain web API that wants a secret in each request. Tomasz, who maintains the integration, assumed he needed three separate mechanisms.

One beta endpoint of the Claude API, `POST /v1/vaults/{vault_id}/credentials`, stores all three kinds as credentials in a vault. The body's required `auth` object has a `type` with three possible values:

- `"mcp_oauth"` creates an MCP OAuth credential, which fits dispatch.
- `"static_bearer"` holds a static bearer token for an MCP server, which fits the warehouse.
- `"environment_variable"` holds a secret substituted into the agent's outbound requests, which fits the weather service.

Each request carries one `auth` object, so Tomasz makes three calls.